The anthropics/claude-code-action repository, home of Claude Code Action, treats CI checks differently when a pull request comes from a fork. According to its contributing guide, the checks usually start only after a maintainer approves them. In addition, jobs that call Claude are skipped on such a pull request. The guide attaches both points to the step in which contributors ensure that all CI checks pass.